# Worked Example: Choosing a Chunk for Claude with Two-Number Embeddings

This example, from Claude Academy's "Building with the Claude API" course, traces how a retrieval-augmented generation (RAG) pipeline picks the text it will send to Claude. It relies on an imaginary embedding model that always returns two numbers: the first measures how much a text concerns the medical field, and the second how much it concerns software engineering.

**The chunks.** Two pieces of a report are embedded.

| Chunk | Raw embedding | Normalized |
|---|---|---|
| Medical Research | [0.97, 0.34] | [0.944, 0.331] |
| Software Engineering | [0.30, 0.97] | [0.295, 0.955] |

The medical chunk picks up some software score from the word "bug", and the software chunk some medical score from "infection vectors". The last column shows normalization, which scales every vector to a magnitude of 1.0. An embedding API typically does this automatically, so the developer has no math to write.

**The query.** A user asks, "I'm curious about the company. In particular, what did the software engineering dept do this year?" The question goes through the same embedding model that processed the chunks. It comes out as roughly [0.1, 0.89], or [0.112, 0.993] after normalization. That vector is sent to the vector database, the store that holds the chunk embeddings, with a request for the closest matches.

**The comparison.** The database judges closeness by cosine similarity, the cosine of the angle between two vectors. Values near 1 indicate high similarity.

- Query against Software Engineering: 0.983
- Query against Medical Research: 0.398

**The result.** The software engineering chunk scores far higher, so the database returns it, and it becomes the context that accompanies the user's question in the prompt to Claude.